Writing internal guidelines for a music-licensing catalog tagger, a platform engineer notes that pasting the caller's whole ID into the subject field admitted exactly one Azure service to Claude. He is about to document this as a universal trick for any sign-in provider.

The field is `subject_prefix` on a Workload Identity Federation rule. It matches the subject (`sub`) of the token presented to Anthropic, and a rule can use it in addition to the `claims` map or instead of it.

The single-identity result comes from Microsoft Entra's subject format. For these identities, `sub` is a fixed-length canonical GUID, so a `subject_prefix` containing the full 36-character object ID can match only that one subject. `subject_prefix` has no such exact-match property in general. His guideline should limit the claim to Entra tokens with the complete object ID and forbid wildcard or partial-GUID values.